**Quick one: Claude Opus 5.5 list prices, including cache reads?**

For Claude Opus 5.5 (`claude-opus-5-5`), per million tokens: $4.00 for input, $0.20 for cache reads and $20.00 for output. The cache-read price is 0.05x the input price on this model, but that multiplier differs by model, so don't carry it over to another one. Cache writes bill at 1.25x the input price for the 5-minute duration and 2x for the 1-hour duration.

As a worked example, a request with 10,000 uncached input tokens ($0.04), 20,000 tokens of 5-minute cache writes ($0.10), 100,000 cache reads ($0.02) and 2,000 output tokens ($0.04) costs $0.20.